**`client.Beta.Bedrock.MemoryStores.Memories` (Anthropic Go SDK, beta)**

`client.Beta.Bedrock.MemoryStores.Memories` is the beta service in the Anthropic Go SDK (anthropic-sdk-go) that manages the individual memories held inside a Bedrock memory store. It exposes five methods. `New` creates a memory, `Get` retrieves one, `Update` changes one, `List` returns the memories of a store, and `Delete` removes one. All five call endpoints under `/v1/memory_stores/{memory_store_id}/memories`.

```go
client.Beta.Bedrock.MemoryStores.Memories.New
client.Beta.Bedrock.MemoryStores.Memories.Get
client.Beta.Bedrock.MemoryStores.Memories.Update
client.Beta.Bedrock.MemoryStores.Memories.List
client.Beta.Bedrock.MemoryStores.Memories.Delete
```